# Choosing a version of Claude's web fetch tool

The web fetch tool in the Claude Messages API retrieves webpages and PDFs, and the `type` string in its definition selects a version. Three questions settle the choice.

**Do you need only part of a large document?** Whole pages and PDFs use up tokens fast. Dynamic filtering addresses this: Claude writes code, runs it on the fetched material and loads only what is relevant into context. It pays off when you pull particular sections from a long document, process a webpage's structured data, pick the relevant information out of a PDF, or want lower token costs on big documents. Select `web_fetch_20260209` or any later version to turn it on. It works with Claude 4.6 and later models and Claude Mythos Preview. The filtering code runs on the code execution tool, which the API switches on for the request itself, so `tools` needs no extra entry.

**Must you be able to bypass cached content?** The optional `use_cache` parameter needs `web_fetch_20260309` or later.

**Do you want response inclusion control for agentic workflows?** The optional `response_inclusion` parameter needs `web_fetch_20260318` or later.

| Version | Dynamic filtering | `use_cache` | `response_inclusion` |
|---|---|---|---|
| `web_fetch_20250910` | No | No | No |
| `web_fetch_20260209` | Yes | No | No |
| `web_fetch_20260309` | Yes | Yes | No |
| `web_fetch_20260318` | Yes | Yes | Yes |

Platform can override these answers. Microsoft Foundry deployments hosted on Azure support `web_fetch_20250910` alone, while Foundry deployments hosted on Anthropic support every version.